**Q: I keep seeing a file called CLAUDE.md in repos that use Claude Code. What is it?**

CLAUDE.md is a markdown file that briefs Claude on a codebase, much as you would brief a person joining the team. It covers four kinds of knowledge: the conventions the team follows, the commands it uses, how the architecture fits together, and the mistakes the team sees most often.

Claude reads the file at the start of every Claude Code session, so each session begins with that background already in place. To decide whether something belongs in it, ask whether a new joiner would need to know it to work in the repo.